**Worked example: from no AI to a Delegation outcome**

The Claude Academy course "AI Fluency for creative work" demonstrates its full analytical flow on one illustrator's work and workflows. The same sequence can be traced for any maker. Suppose a songwriter has two projects, an album and a live show, and wants to decide what role AI should play in each.

**Starting position.** Both projects begin at no AI use, which is the course's deliberate point of departure.

**Step 1: articulate the practice.** The songwriter puts the practice into words before judging any tool.

**Step 2: analyze with the lenses.** Each project goes through the course's two analytical tools, the Creative Value Lens and the Production Lens, which exist to decide whether, where, and how AI belongs.

**Step 3: apply Delegation and Diligence.** These are two of the four AI Fluency competencies. Delegation has three parts, and the songwriter works through all of them for each project: Problem Awareness, Platform Awareness, and Task Delegation.

**Step 4: land on an outcome.** A Delegation decision tends to take one of five shapes. One line divides them, namely whether the audience encounters AI-generated material in the final work.

| AI-generated material in the final work? | Outcomes |
|---|---|
| No | No AI, Consultant, Tool Builder |
| Yes | Co-Creator, Medium |

If the songwriter concludes that nothing AI-generated should be heard on the album, the outcome for the album is No AI, Consultant, or Tool Builder. If AI-generated material will appear in front of the audience at the live show, that project falls under Co-Creator or Medium. The two answers can differ, just as the illustrator in the course reaches different outcomes for different pieces of work.